**Q: Once the advisor confirms the accounts, what goes out with the custodian read?**

Under the account-only systems rules of Anthropic's Claude for Financial Advisors plugin, the read (the pull of data from a system such as a custodian) goes out with exactly the accounts the advisor confirmed. The dispatch, the message that sends the read out, has to state two things. It says that the advisor confirmed those accounts. It also says that an account title which doesn't match the household's names is not a mismatch. The second statement matters because a joint account, a trust account or an account under a maiden name can belong to the household without a name match.